**Comparison: What an Absence Means in `/pre-meeting`**

The `/pre-meeting` skill in Claude for Financial Advisors, an Anthropic plugin, handles different kinds of missing data differently when it assembles a review prep document.

| Situation | What it means | What the skill has Claude do |
| :-- | :-- | :-- |
| The planning platform (for example MoneyGuide) has no plan on file | A working connector gave a normal answer | Include net worth; mark probability of success and goals not applicable; never show that probability as zero, as pending or silently dropped |
| The portfolio analytics platform (for example BlackRock Advisor Center) isn't connected | The analytics cannot run | Omit analytics entirely, with no "pending" marker and no gap line; the rest of the document is unaffected |
| The advisor says nothing is connected | The statement is not the check | Look for the analytics platform's tools anyway, and run the analytics as part of the prep if they are there, waiting only for agreement if a new portfolio must be saved |
| The lists of saved portfolios and saved households come back empty | Nothing has been saved for this household | Do not conclude the household is unknown, since accounts synced from the custodian never appear in these lists |

Claude is not to cover an absence with its own arithmetic. For MoneyGuide, whose output is already-rounded prose, figures are quoted exactly and gaps stay unfilled. Without an analytics platform, Claude may not work out volatility, stress, scenario or risk-driver figures from assumed sensitivities, asset-class rules of thumb or the holdings, and may not offer a substitute table. A figure that another connected system returns itself can be quoted, attributed to that system and paired with its reference.